**Q: I'm new to crypto accounting and just exported the plain transaction list from TRES. What would Claude look at if I ran it through the plugin?**

That sounds like the Transaction Ledger report, whose type is `BASIC_RAW_TRANSACTIONS`. The TRES Finance plugin for Claude Code includes a skill named `tres-report-analyzer`, and its playbook gives Claude a checklist for this report's `raw_data` tab.

Claude is told to report the total transaction count and date range, and a breakdown by classification (trade, transfer, fee, deposit, withdrawal, etc.). The list continues with the top 5 transactions by fiat value and the count of internal vs. external transactions. Volume is to be reviewed by day or week to spot unusual spikes, and any unclassified transactions are to be both counted and listed.